`pending` remote sessions and re-saved files are two sources of Claude Compliance API 404s that reflect timing and not deletion. A remote session runs in the cloud, and while it is `pending` it is still being provisioned and has no transcript, so its messages endpoint returns 404 until the session starts. For a file in the new projects experience, an ID from before the last save usually returns 404 although the file remains.